**Q: We've run our small pilot of unified Claude and we're ready to go company-wide. Is an announcement email all that's left, or is there more to the last step?**

An announcement covers part of it. "Roll out to everyone" is the fourth and final stage in Claude Academy's collection for Enterprise Owners, admins and security teams who are moving an organization to unified Claude, the experience that brings chat and Cowork together. The stage has two actions: tell people what changes, and give them a first task.

Plan for both, so that members receive an explanation of the change along with something specific to do. This stage follows "Set up and pilot" and completes the path from first read to full rollout.